`anthropic.SessionToolRunnerOptions.Tools` lists the custom tools that the Go SDK's session tool runner can execute for a Claude Managed Agents session. Its elements are `anthropic.BetaTool` values, which `toolrunner.NewBetaToolFromJSONSchema` builds. Each one has to carry the same name that the tool has on the agent.

```go
runner := client.Beta.Sessions.Events.NewToolRunner(runCtx, session.ID, anthropic.SessionToolRunnerOptions{
    Tools: []anthropic.BetaTool{runTests}, // from toolrunner.NewBetaToolFromJSONSchema, named as on the agent
})
defer runner.Close()
```